**Boss wants our AWS account linked today, but my page in Anthropic's Verification Portal is view-only. Who can actually do it?**

When the portal says "You have view-only access here", the page has no **Link account** button for you. The person to ask is an admin of all the organizations that are linked to yours in the portal. Have that admin link the cloud account, or contact Anthropic support.

Even with a deadline, don't switch to another organization to make the button appear. You can't move the link afterward, so the AWS account would end up linked from an organization that you didn't intend. The same warning applies to Google Cloud projects and Azure subscriptions.